The expression `$client->beta->agents->versions->list($agent->id)->pagingEachItem()` gives PHP code (SDK 1.0.0+) something to loop over that covers every version of a Claude Managed Agents agent. Each item has a `version` property and an `updatedAt` property. The timestamp becomes printable text through `->format(DateTimeInterface::ATOM)`.

```php
foreach ($client->beta->agents->versions->list($agent->id)->pagingEachItem() as $version) {
    echo "Version {$version->version}: {$version->updatedAt->format(DateTimeInterface::ATOM)}\n";
}
```